**Update Federation Issuer and archived issuers**

Update Federation Issuer, the Claude API's beta endpoint `POST /v1/organizations/federation_issuers/{federation_issuer_id}`, does not work on archived issuers. A federation issuer is an external OIDC identity provider registered with the organization, and once it is archived it can no longer be updated. A call that targets an archived issuer returns HTTP 400. The way forward is to create a new issuer with the desired settings.